**Is the new model better at my work?**

Public scores reveal little about how a model will handle your own research, and new models arrive frequently. A benchmark made of your own tasks answers the question within minutes of trying a new release. Building one, and deciding in advance what you will do when AI improves at those tasks, is the subject of "Set benchmarks for the progress that matters to you," the closing section of Claude Academy's AI Fluency for Scientists (beta).